A technical writer must decide whether to update the docs now or ask someone first. She needs the wording of an answer to tell her how solid it is.

The knowledge-synthesis skill in Anthropic's enterprise-search plugin has Claude match its phrasing to its confidence. Confidence is high when multiple fresh, authoritative sources agree, and Claude then makes a direct statement, as in the skill's example: "The team decided to use REST for the API redesign."

Confidence is moderate when there is a single source or the material is somewhat dated. Claude then names the basis for the answer and notes that things may have moved on:

```
Based on the discussion in #engineering last month, the team was leaning
toward REST for the API redesign. This may have evolved since then.
```

The second wording shows the writer where the claim came from and how old it is.